Prompt caching on the Claude API is a free win, a change that lowers cost without lowering output quality, but a test against a cold cache can make it read as a regression. With nothing cached yet, the 1.25x cache writes dominate the measured bill. To validate a caching change, warm the cache first: run the sample requests sequentially and count cost from the second request on.